Before her school district's facilities team lets an assistant touch its work tracker, Olga wants to know what the assistant could add or alter there. A list of names would let her brief the team.

The monday.com connector in the Claude marketplace lists 24 tools. Those for creating and changing work include:

```
create_items_and_tasks
create_boards_and_projects
create_workflows_and_approvals
create_dashboards_and_portfolios
create_forms_and_intake
create_notifications_and_updates
create_update
update_items_owners_and_status
```

Seven of these eight names begin with `create`, and they refer to items and tasks, boards and projects, workflows and approvals, dashboards and portfolios, forms and intake, notifications and updates. The eighth, `update_items_owners_and_status`, begins with `update` and names items, owners and status. Olga should note that `create_update` and `create_notifications_and_updates` are separate entries among the monday.com connector's tools.